**Q: We auto-delete idle sessions in Claude Desktop on 3P, but a few people should keep their history. How do I exempt them?**

Set all three retention periods to 3650 days in those people's configuration. Claude Desktop on 3P (third-party mode) has a separate key for each kind of session:

- `chatSessionRetentionDays` for chats
- `taskSessionRetentionDays` for tasks
- `codeSessionRetentionDays` for Code sessions and conversations

Each key accepts an integer from 1 to 3,650, so 3650 is the longest period allowed, and all three have been available since version 1.52386.0. Before Claude Desktop 19.28495.0, the task key is named `coworkSessionRetentionDays`, and later versions read both names. For Code conversations, keep in mind that `cleanupPeriodDays` in Claude Code's managed settings, or under 2 in a user's own, can still delete them sooner.